**Running an agent once, on the latest or a fixed version**

Running a Claude Managed Agents agent means choosing which of its versions to use. A plain id string in the `agent` field selects the newest version, while an object fixes a specific one:

```json
"agent": {"type":"agent","id":"...","version":1}
```

The `ant` CLI form is:

```bash
ant beta:sessions create --agent "$AGENT_ID" --environment-id "$ENV_ID" --title "first run"
```

The HTTP body for `POST /v1/sessions` may add `vault_ids` and `resources` (memory_store, file or github_repository). Creation provisions the sandbox, but the agent begins working only when the first event arrives. Each such single run is called a session.